**How to start managing Claude Desktop from the Enterprise Admin Console**

The Enterprise Admin Console is an optional web console, in beta as of September 8, 2026, for managing Claude Desktop on third-party clouds. Getting started takes the following steps.

1. **Confirm that the console applies to you.** It is meant for organizations that run Claude Desktop on third-party clouds.
2. **Ask your Anthropic representative.** The console becomes available only once Anthropic sets up an organization for your deployment, and the request to your representative is the starting point.
3. **Sign in at claude.ai/admin-settings.** This comes after the request to your representative.
4. **Configure the deployment.** In the console, you set the inference method, MCP (Model Context Protocol) servers, plugins, users, and role-based access.
5. **Have people sign in to the app.** Each person's copy of Claude Desktop gets its settings when that person signs in.

Moving administration to the console does not move your model traffic. The inference provider, meaning the cloud service that handles model requests, stays the one you use on Amazon Bedrock, Google Cloud, or Microsoft Foundry, and requests from Claude Desktop keep going to it.